**My understanding is that even with good AI tools, a founder can't just switch them on and walk away. Is that Anthropic's view too?**

It is. "The founder's playbook: Building an AI-native startup" cautions that this work "doesn't happen on autopilot", because the founder orchestrating the AI tools needs to know how and when to apply them. The payoff Anthropic describes depends on that skill. Founders who effectively harness AI's research, automation and agentic coding capabilities can build a startup that operates with far more leverage than its headcount suggests. The playbook adds that they also get to dedicate the majority of their time and bandwidth to the work that actually matters.